**Worked Example: One Chat Through Auto in Claude Enterprise**

This example follows an illustrative conversation by an employee whose model picker is set to Auto, the model router that Anthropic launched in beta for Claude Enterprise on December 14, 2026. Auto has Claude read the first message of a new chat to choose an effort level and one of three models: Claude Haiku 5.5, Sonnet 5.5, or Opus 5.5.

**Message 1: a greeting.** The employee types "Hi, Claude." Auto picks a model only once there is a specific task, and a greeting contains none. A chat that opens this way, or with a general question, usually starts on Sonnet 5.5 until there is a task to match.

**Message 2: a task.** The employee asks Claude to analyze a dataset. Now Auto has something specific to match. Data analysis was one of Anthropic's launch examples of the multi-step or high-stakes work assigned to Opus 5.5, although Anthropic said the matching may change over time.

**Later messages.** The employee asks follow-up questions, and the conversation generally stays on the model that Auto picked. The reason is the prompt cache, which lets Claude reuse the earlier conversation instead of reprocessing it with every message. Every model keeps a separate cache, so changing models in the middle of a chat means that the full conversation is reprocessed at a higher cost.

**The bill.** Using the router adds no charge of its own. The chat session is billed at the standard rate for the model that Auto picked.